A site reliability engineer at a university wants Claude Cowork to write up her on-call week for the colleague taking over. She looks for the Engineering plugin and finds that her admin manages plugins and has not made it available. She wonders whether she has to wait.

She does not. For an on-call handoff brief, the Engineering plugin is optional. Its skills, including `/standup` and other incident-and-ops skills, are a starting point already structured to summarize a shift from the alert stream, but the handoff prompt works without them. She skips the plugin step and asks Cowork directly to write the handoff for her shift, naming pages, customer-support escalations and production deploys, with a status, a one-line cause and what to watch for each item.